Shrinking what an ultrareview has to cover is the way past its size limits in Claude Code. Breaking the work into smaller branches, each reviewed separately, does this; begin with the files the refusal lists, since they account for the most changed lines, and give them a branch of their own. Choosing a nearer base also works: `/code-review ultra develop` restricts the review to the diff against `develop`. These are the two remedies for `Diff is too large for ultrareview`.